A developer writing an architecture overview for a code-review bot reaches the row on data retention. The bot uses direct model calls for quick comments and hosted agent sessions for larger refactors, and both send traces to a dashboard. Which retention status applies to those traces?

On Claude Platform, OpenTelemetry API tracing is eligible for zero data retention (ZDR), with restrictions for Covered Models. Eligibility is inherited: spans, the records that make up a trace, have the same ZDR eligibility as the feature that produces them.

The applicable endpoint is `/v1/messages`, the Messages API. Claude Managed Agents isn't eligible for zero data retention, so spans from its sessions aren't either. The overview should list the two paths separately: Messages API spans are eligible, subject to the Covered Models restrictions, and Managed Agents spans are not eligible.